A mobile-app studio copies a configuration block to connect its Claude agent to a second GitHub setup, changes the details and leaves the label untouched. It also wonders how much more it can attach to one agent.

In Claude Managed Agents, such connections are listed in the agent's optional `mcp_servers` array, passed to `agents.create()`. MCP servers supply standardized third-party capabilities such as GitHub or Asana. An agent may have 20 at most, and their names must be unique, so the copied entry needs its own name.

The optional `tools` array has a separate limit of 256 entries and can mix three kinds:

- the pre-built Claude Agent tools, type `agent_toolset_20260401`
- MCP tools, type `mcp_toolset`
- custom client-side tools

The studio can therefore combine the pre-built toolset, its MCP tools and its own build-trigger tool on a single agent.